An empty Ruby file is open on the screen of a freelancer starting a product-description writer for a pottery studio's shop. He plans to trace his Claude API calls from day one and is unsure which libraries to load and whether the client needs special arguments.

Tracing with OpenTelemetry takes two require lines. `require "anthropic"` loads the Anthropic Ruby SDK, and `require "opentelemetry/sdk"` loads the OpenTelemetry SDK. Next comes the registration of the tracer provider, which must precede the first call to be traced. After that, the client can be created as plain `Anthropic::Client.new`, with no arguments.

```ruby
require "anthropic"
require "opentelemetry/sdk"

OpenTelemetry::SDK.configure do |config|
  config.add_span_processor(
    OpenTelemetry::SDK::Trace::Export::SimpleSpanProcessor.new(
      OpenTelemetry::SDK::Trace::Export::ConsoleSpanExporter.new
    )
  )
end

client = Anthropic::Client.new
```

With this file as his starting point, every span (a recorded operation in a trace) is printed to the console.